**One issuer URL, exact in two places**

The authorization server's issuer URL has to appear exactly in both servers' metadata for workload authorization grants, the JWTs that a self-hosted Claude Managed Agents deployment signs. Its host matters as well: a token endpoint on a private address must be on that same host. The authorization server states the URL as `issuer`, next to a query-free `https` `token_endpoint` and the JWT bearer grant type under `grant_types_supported`. The MCP server, whose `resource` field gives the URL that agents call, adds it to `authorization_servers`.